The L Suite is the organization behind the TopCounsel plugin in the Claude marketplace. By its own description, it is "the leading community of 5000+ inhouse counsel". In-house counsel are lawyers employed within a company or other organization, as opposed to outside counsel, who are hired externally. The word "leading" and the figure of 5000+ are both The L Suite's claims about itself.